**`Notification` hook matcher in Claude Code**

The matcher of a Claude Code `Notification` hook filters on notification type, so the hook runs only for the types it names. The values are:

- `permission_prompt`, `idle_prompt`
- `auth_success`, `auth_storage_failure`
- `elicitation_dialog`, `elicitation_url_dialog`, `elicitation_complete`, `elicitation_response`
- `agent_needs_input`, `agent_completed`
- `quota_auto_resume_fired`, `quota_auto_resume_stale`, `quota_auto_resume_disabled`
- `plugin_notification`

A hook with no matcher fires on every `Notification` event, whichever type it carries.